**I've always controlled reasoning with `budget_tokens`. What budget should I give Claude Fable 5.1, and can I turn thinking off?**

Neither option applies to this model. `budget_tokens` belongs to extended thinking, the manual mode found on earlier Claude models. Claude Fable 5.1 has exactly one thinking mode, adaptive thinking, and it is always on. With adaptive thinking the model itself decides how much to think. Your control over that depth is the `effort` parameter, which steers the decision. Leave `effort` unset on the Claude API and Claude Fable 5.1 uses `high`. When porting older code, replace the idea of a fixed thinking token budget with a choice of effort level.